**Finding which version of a skill a member downloaded**

To learn which version of a skill ended up on a member's device, query compliance activities in the Claude API with `GET /v1/compliance/activities` and look at the download record. An explicit download is logged with the type `claude_skill_downloaded`, and the downloaded version sits in its optional `skill_version` field. Unversioned skills have no version to report, so their download records leave that field unset.